At a large retailer on Slack Enterprise Grid, the merchandising and supply teams have separate workspaces and one channel shared across both. Priya, a Claude Tag admin, added a bundle to that channel so Claude would have extra access there. It seemed to have no effect, so she tried adding the same bundle to the channel's workspace. A fresh thread still showed none of the bundle's access.

The cause is how Claude Tag treats this kind of channel. A bundle is the unit of access an admin attaches to a workspace or channel, and ordinarily a channel gets its workspace's bundles plus its own. When a channel is shared across workspaces in an Enterprise Grid, bundles attached to the channel don't apply, and bundles attached to its workspace don't apply either. Re-adding the bundle at either of those two levels won't change the result while the channel stays shared across workspaces.